# How to Handle Button Clicks in Zoom Chatbot API Message Cards

This how-to follows the button-actions example in the team-chat skill of the Zoom plugin, a Claude plugin for planning, building and debugging Zoom integrations. The plugin lives under `partner-built/zoom-plugin` in Anthropic's knowledge-work-plugins GitHub repository.

The approach rests on one behavior described in that example: a button in a Zoom Chatbot API message card sends a webhook when someone clicks it. A webhook here is a request that Zoom delivers to an endpoint your app runs, and your handler is the code that receives it.

**Step 1. Send the card.** Include `actions.items[]` in the card, and give every button in that list its own unique `value`.

**Step 2. Receive the click.** When a button is clicked, Zoom sends `interactive_message_actions` to your webhook.

**Step 3. Route on the value.** Have your handler decide what to do based on the `value` of the button that was clicked.

**Choosing the values.** Step 3 depends on the strings you picked in step 1. The example's routing tip is to use stable action IDs, and it offers three samples:

```
approve_request
reject_request
open_ticket:123
```

The first two are plain action names. The third joins an action name and a number with a colon.

Before you finish, check the card and the handler against each other. Each `value` in `actions.items[]` should differ from the others on the card, and the handler should have a route for each one.